Insurance adjusters rely on an agent that takes screenshots and fills in forms on carrier websites through the Claude API. Its developer changed only the model ID to `claude-fable-5-2`, and now the request returns a 400 error.

The culprit is the `tools` entry of type `computer_20251124`, the earlier computer use tool. Claude Fable 5.2 rejects it with a 400 error on every platform except Amazon Bedrock. The replacement is the computer use toolset, `computer_toolset_20260801`, and the move has three parts. First, drop the computer use beta header. Second, send the entry without a `name` and without display dimensions:

```python
tools = [{"type": "computer_toolset_20260801"}]
```

Third, update the agent loop, the code that carries out the model's computer actions, so that it works with the toolset. Swapping the type string is only one part of the migration.